**Questions and answers: why a Managed Agent's web calls come back empty or with errors**

These answers cover the `web_search` and `web_fetch` tools in Claude Managed Agents, which uses the beta header `managed-agents-2026-04-01`.

*Every `web_fetch` call returns an error, yet the session is alive. What happened?*
One possibility is that an administrator turned off web fetch on the **Capabilities** page of the Claude Console. That setting applies to sessions: each call hands the agent an error result without ending the session.

*Does web search behave the same way?*
Yes. With web search disabled on that page, `web_search` returns an error result to the agent and the session carries on.

*Search works, but expected sites never appear. Why?*
If the organization restricts search domains, a result has to be allowed by that restriction and by the agent's per-tool lists before it is delivered. In a cloud environment with `limited` networking, search also drops results from hosts that the environment's `allowed_hosts` list does not match.

*The starting URL is permitted, so why did the fetch fail?*
Look at where it redirects. When the organization has set allowed or blocked domains for web fetch, the original URL and any redirect target must each clear the organization's list and the agent's lists. Exclusion by any one of them produces an error result.

*What does `url_not_allowed` point to under `limited` networking?*
In such a cloud environment, `web_fetch` returns that error result when the URL's host is not matched by `allowed_hosts`.